A platform engineer keeps his company's plugin catalog under the `acme-corp` owner on `github.com`. He adds a plugin from a private repository that belongs to a partner's GitHub account and expects the catalog's login to cover it.

It won't. The catalog is a git-hosted plugin marketplace for Claude Desktop on 3P (third-party), and the marketplace credential is the credential configured for that marketplace. When the marketplace lists a plugin from another repository, Claude Desktop uses this credential for the clone only if the plugin's repository is on the same git host as the marketplace. On a host that many organizations share, such as `github.com`, both repositories must also have the same owner. The partner's repository passes the host test and fails the owner test. A plugin repository under `acme-corp` on `github.com` would meet both conditions.